**Get Bundle Target (Claude Tag, beta)**

Get Bundle Target is a beta endpoint in the Claude Tag part of the Claude API. It retrieves exactly one Bundle Target, the object that records one Bundle attached to one Slack channel or one Slack workspace. The request uses the GET method and carries two identifiers in its path, the Bundle's first and the Bundle Target's second:

```
GET /v1/organizations/claude_tag/bundles/{bundle_id}/targets/{target_id}
```